**The steps from template to refined test data**

Getting from a prompt template to usable synthetic test data involves finding the template's placeholders, formatting any example values as blocks, asking Claude to write test cases, and then refining the output over repeated passes. Python functions covering each of those four steps ship in a single Claude Cookbook notebook that Anthropic published on August 16, 2024, named "Generate synthetic test data for your prompt template."